**Q: We tagged a claude.ai project with the wrong cost code for half the month. If I fix the tag now, the whole month moves to the right code, correct?**

It won't move. In the Usage and Cost Analytics API's reports by project tag (beta, Claude Enterprise only), usage is attributed to whatever value the project carried at the time the usage happened. Editing the tag leaves the earlier usage under the old value. The same rule applies when you add a tag to a previously untagged project or remove one: past usage stays where it was. So if the project's `cost_code` becomes `CC-4410` today, the first half of the month still reports under the previous code.